**Questions and answers: a local thread and a second project in Claude Code**

A developer's Claude Code project (public beta) has a thread, the session Claude started for one task, running on their laptop through Remote Control. The thread turned up a crash that belongs to a different project of theirs.

**Why did the thread use my laptop's hooks and MCP servers?**
A thread running through Remote Control works with that machine's files, tools, MCP servers, and Claude Code settings, including hooks and permission rules. It uses these instead of the project's cloud environment.

**It followed my project instructions but seemed unaware of project memory. Is that expected?**
Yes. A local thread starts with the project's instructions, and its memory files aren't loaded.

**How can I tell which folder it's working in?**
Click the laptop icon in the thread's header. The icon indicates whether the computer is connected, and clicking it shows the folder in use and offers a way to turn the connection off.

**What happens if the laptop sleeps or I quit the app?**
The thread runs only while the computer is awake with Remote Control on. Sleep pauses it. Quitting the Claude desktop app or `claude remote-control` stops it.

**How do I hand the crash to my other project?**
Go to the project conversation, say what to send, and name the receiving project: "Send this stack trace to my Mobile app project and ask for a fix". Messages between projects are available on Pro, Max, and Ultra plans; Team and Enterprise plans need an Owner to turn on **Messages between projects** first.

**Where would an answer arrive?**
If Claude in the Mobile app project replies, you'll find the reply in the conversation from which you sent the message.